**Blocking tool calls while the tools are still in the request**

A billing assistant on the Claude Messages API sends `send_email` and `create_invoice` in `tools` on every request, but for a final summary it wants no tool called at all. Omitting `tool_choice` won't do that, since a request with tools defaults to `auto` and leaves the decision to Claude. The setting that stops Claude from calling tools is `{"type": "none"}`. A request without any tools already has `none` as its default.